**How Claude for Manufacturing skills read an older profile**

The config profile contract of the Claude for Manufacturing plugin, kept in the onboarding skill's `config-profile.md`, defines the plant profile: the `## Plant context` block that stores a plant's setup for every skill to read. That block has a `Profile version` field, which goes up when the schema changes. For a skill that reads a profile of an older version, the contract gives a narrow rule. The skill fills only the fields it needs, and it leaves the rest of the profile alone.